`fallback` blocks appear in a response that went through client-side fallback, the beta Claude SDK middleware for retrying refusals, and they mark the handovers from one model to another. The response also names the model that really answered, which may be a fallback and not the one requested. Server-side fallback responses follow the same conventions, although the two mechanisms aren't identical and some details differ.